Requests to any Claude model, including ones outside the set that Enterprise Frontier Safeguards (EFS) covers, can start being refused in about an hour under one outage condition on Claude Models on Google Cloud (Google managed), where EFS is in beta. Those affected are the platform's end customers who share the failed resource, and refusals can last until it functions again. That condition is an unavailable EFS encryption key.